A team lead reviewing a post-test report wants to know the order in which it was put together, so he can tell whether the recommendations came before or after the evidence was read.

The skill-creator plugin's Post-hoc Analyzer agent, which explains why one skill won a blind comparison, works through eight steps:

1. Read the comparison result.
2. Read both skills.
3. Read both transcripts.
4. Analyze instruction following.
5. Identify winner strengths.
6. Identify loser weaknesses.
7. Generate improvement suggestions.
8. Write the structured analysis to `{output_path}`.

The first three steps are reading, the next three are evaluation, and suggestions come only at step seven, based on that analysis. The last step saves everything to the path supplied in the `output_path` parameter.